**Allow public client flows**

**Allow public client flows** is a Microsoft Entra ID app registration setting that must be **Yes** when Claude Desktop on 3P signs in through the OS identity broker. Change it in the registration that the feature signs in against, in addition to any API permissions the feature needs. It is under **Authentication**, on the **Settings** tab under **Web and SPA settings**; older portal versions place it under **Advanced settings**. Entra ID needs it because brokered token requests carry no client secret.